**Why session quality surveys stopped appearing, and how to opt back in**

If Claude Code no longer shows its "How is Claude doing?" session quality surveys although `CLAUDE_CODE_DISABLE_FEEDBACK_SURVEY` was never set, another environment variable may explain it. Surveys are switched off whenever `CLAUDE_CODE_DISABLE_NONESSENTIAL_TRAFFIC`, `DO_NOT_TRACK` or `DISABLE_TELEMETRY` is set. To get surveys back in that situation, opt in with the variable `CLAUDE_CODE_ENABLE_FEEDBACK_SURVEY_FOR_OTEL`.